Pages can end up half-handled, and the fictional web shop's policy says what follows. If someone acks on the pager but the thread stays silent while the problem continues, the response is exactly one nudge in the thread that names the signal still firing, with no second page. If a signal clears and then fires again, paging is decided afresh. If the page call reports success yet no pager incident appears shortly afterward, the fallback path applies. The example ONCALL.md in Anthropic's oncall-kit calls these partial states and logs each in `paging-log.md`.